Resource-based tracking is an alternative to tasks that Model Context Protocol (MCP) proposal SEP-1686 (created 2025-10-20) considered. A tool returns a linked resource that communicates the operation's status, and clients subscribe to it for updates. The proposal found this technically feasible, and servers remain free to adopt it. However, it is convention-based rather than standardized, like splitting a tool into `start_tool` and `get_tool`. Clients have no consistent way to distinguish ordinary resources meant for models from status-tracking resources meant for the application, or to correlate a returned resource with the original tool call.